**Checking user-made skills before anyone uses them**

Skills that people write themselves or upload into Claude Desktop can be put through a security scan first, so that one which fails is blocked instead of becoming usable. Every created or uploaded skill is covered. For third-party (3P) deployments, release v4.4212.0 of 2026-10-29 introduced this check as a setting in beta named `skillScanningEnabled`.